When a research project needs more credits than a seat on the Claude Team plan for scientists provides, the group can ask Anthropic for extra usage or API credits, intended to support months of sustained work. The credits are not automatic, since the group must submit an application and Anthropic reviews it on merit. The route for this request is AI for Science, the grant program Anthropic runs for ambitious research projects.